**The agent toolset in Claude Managed Agents**

A Managed Agents agent can receive a whole group of tools through a single entry in its `tools` list, whose type is `agent_toolset_20260401`. A small but complete agent, created with the Anthropic Python SDK's `beta` namespace, shows the structure:

```python
agent = client.beta.agents.create(
    name="Coding Assistant",
    model="claude-opus-5-6",
    tools=[
        {
            "type": "agent_toolset_20260401",
            "default_config": {"enabled": True, "permission_policy": {"type": "auto"}},
            "configs": [
                {"name": "web_fetch", "enabled": False},
                {"name": "web_search", "enabled": False},
            ],
        },
    ],
)
```

Settings are made at two levels. `default_config` applies across the toolset; here it switches tools on and sets the permission policy to `auto`. `configs` is a list whose entries each pick out one tool by `name`. In the example, those entries turn off the two web tools while the toolset default stays enabled.

The `auto` policy means that a tool call can pause and wait for approval. The application answers from the loop that reads the session's event stream. If no person is monitoring the run, that loop should reply `deny`. It must never reply `allow` to every paused call.

Model, system prompt and tools are all properties of the agent object, which is why creating the agent comes before starting any session. A session that needs different values for any of the three can supply them with the `agent_with_overrides` form of its `agent` parameter, and the override lasts for that session only.